A maker of escape-room kits ships the same puzzle-script writer on four clouds setups: Amazon Bedrock, Amazon Bedrock (bedrock-runtime), Claude Platform on AWS and Microsoft Foundry (hosted on Azure). Scripts get truncated, and the team wants to know where its choice of model is narrowest for finishing them in a second call.

That capability is Resumable Messages, a beta that needs `resumption-2026-10-08` and continues a paused turn from a resumption token. Of the four, Microsoft Foundry (hosted on Azure) has the fewest models, with seven: Claude Opus 5.5, Claude Opus 5, Claude Opus 4.8, Claude Sonnet 5.6, Claude Sonnet 5.5, Claude Sonnet 5 and Claude Haiku 5.5.

Amazon Bedrock has ten, while bedrock-runtime and Claude Platform on AWS have eleven each. Both Bedrock options exclude AWS GovCloud, and bedrock-runtime works through InvokeModel only, not Converse.